**Design note: protecting user data during an offline package rollout on Windows**

*Scope.* This note covers Claude Desktop on third-party (3P) on Windows devices where the standard package is replaced by an offline package of the same version. Two things need a plan: the backup of user folders, and the period between removing one package and provisioning the other.

*Backup capacity and tooling.* Each backed-up folder can be 10 GB or more, so storage is sized per folder and per user. We pick a copy tool that supports paths longer than 260 characters, and we check that every file was copied. The backup leaves out any profile that we can't reach, such as one in a container that isn't attached.

*Backup handling.* The copy holds full conversations and sign-ins. It is encrypted, access to it is restricted, and it is deleted when no longer needed. For a restore, we contact our Anthropic representative.

*The gap.* After the standard package is removed, no user has Claude Desktop until the offline package is provisioned. Windows can delete each user's `C:\Users\<user>\AppData\Local\Packages\Claude_pzs8sxrjxfjjc` folder in that time, and a user signing in is one event that can cause it. Until provisioning succeeds, nobody signs in to Windows, signs out, or restarts the device.

*Failure inside the gap.* `Add-AppxProvisionedPackage` can fail with `0x80070005` ("Access is denied"), and Anthropic's Intune script `Install-Claude.ps1` can print "ERROR: Access is denied." and exit with code 1. Each signed-in user then selects **☰ > File > Exit**, and we rerun the command or script right away. After a second failure, or any other error, there is no restart and no sign-out, and we contact our Anthropic representative.